**A wrong `forceLoginOrgUUID` locks people out of Claude Desktop**

`forceLoginOrgUUID` in the Claude Desktop policy (v1.2581.0 or later) limits sign-in by claude.ai organization ID, so its value should be checked before deployment. When the deployed ID isn't your organization's, your people can't use Claude Desktop. The one exception is anyone who also belongs to an organization that has that ID. Recovery takes two steps: deploy the correct ID, then have the affected people restart Claude Desktop.